A finance analyst opens a forecasting workbook left behind by a colleague who quit last month. Changing one number on the second tab moves totals on three others, and nobody can say why. New quarters are due soon.

Claude Academy has a use case for this, titled "Understand and extend an inherited spreadsheet." It is a 15-minute Finance exercise for Claude. It targets the complexity that handed-down workbooks tend to hide: formulas that depend on other formulas, assumptions scattered over several tabs, and calculations that cascade with no documentation.

The order of work matters. The analyst uploads the workbook and first has Claude explain the existing formulas and structure. Once the model is understood, Claude adds the new data and keeps the original logic intact.